A QA engineer notices that an automated reviewer uses two bug hunters and asks whether they simply do the same job twice. In the `/code-review` command of Anthropic's code-review plugin (anthropics/claude-plugins-official), agents 3 and 4 are both Opus bug agents running in parallel, but their instructions differ.

Agent 3 scans for obvious bugs. It is told to focus only on the diff, meaning the changed lines, without reading extra context. It should flag only significant bugs, ignore nitpicks and likely false positives, and leave out any issue that it cannot validate without looking outside the git diff.

Agent 4 looks for problems in the introduced code, such as security issues or incorrect logic. It is told to look only for issues that fall within the changed code. Both agents are thus confined to what the pull request changes, and agent 3 also has the explicit diff-only rule.